**I pulled our org settings through the Compliance API and saw a review level of `medium`. So every repo gets medium-level reviews from Claude, right?**

Not necessarily. The value you saw is `claude_code_review_level`, a string setting returned by the effective organization settings endpoint, `GET /v1/compliance/organizations/{organization_id}/settings`. It gives the default level for Claude's code reviews, and the possible levels are `low`, `medium` and `high`.

Being a default, it covers only the repositories that have no review level of their own. A repository with its own level falls outside this setting, so `medium` here tells you how the remaining repositories are handled and says nothing about those configured individually. As with other string settings in the response, null would mean that no value is configured.